**Asking about a repository in one Claude conversation**

To ask Claude about a GitHub repository within a single chat, start with your GitHub account connected to Claude. The **+** control at the message box's lower left opens a menu containing **Add from GitHub**. From there, either paste the repository's URL or search among repositories you can access, then confirm with **Add repository**. The repository URL is placed in your message, and you send it with your question. This flow belongs to Claude's GitHub integration.